**Q: At what point is on-demand tool loading worth it with the Claude API? A colleague says not to bother until we have hundreds of tools.**

The threshold is much lower than that. Tool search, the feature that keeps tool definitions out of context until Claude asks for them, fits once an agent has 10 or more tools and most of them go unused on a typical turn.

Count is one signal. The other is baseline context usage, meaning the space consumed before the real work starts. When that becomes noticeable, adding tool search is reasonable too. An agent with 15 tools that touches only two per turn is a good candidate, since the other 13 definitions would otherwise be loaded upfront without being needed.